**A refusal counter that undercounts on the Claude API**

A dashboard that tallies declined requests by looking for a non-null `category` will miss some of them. The Claude API leaves both `category` and `explanation` as `null` for a refusal that fits no named category, and neither gets filled in later. Examining `content` is the wrong approach too. What the counter should test on each 200 response is whether `stop_reason` equals `"refusal"`.